**The Unreal Reference Map in the Zoom Plugin**

Anthropic's knowledge-work-plugins repository on GitHub contains a Zoom plugin under `partner-built/zoom-plugin`. It is a Claude plugin for planning, building, and debugging Zoom integrations, and one of its aims is to route users to the right Zoom references without making them read the whole documentation tree first. Its meeting-sdk/unreal skill includes a file titled "Unreal Reference Map", stored at `skills/meeting-sdk/unreal/references/unreal-reference-map.md` inside the plugin directory. The file summarizes Zoom's documentation and API reference for the Meeting SDK on Unreal.

Two web locations underlie the summary. The docs are listed at https://developers.zoom.us/docs/meeting-sdk/unreal/, and the API reference at https://marketplacefront.zoom.us/sdk/meeting/unreal/MSDKUnrealSDKreferencedocs.html. The map also records how much of this material was captured, in what it calls a crawl coverage snapshot, meaning a count of the pages collected. That count was 6 pages of docs and 1 page of API reference. The second figure comes with a note describing the API reference as a "single consolidated mapping page".

The map then characterizes what that one page holds. The Unreal SDK is described in terms of wrappers around the base Meeting SDK, and by the map's account the API reference lists many wrapper interfaces and controllers. It also states explicitly which methods are available across the C++ wrapper and the Blueprint wrapper, so a developer can look up whether a method exists in the wrapper that a project uses.